A platform engineer whose company already runs on AWS is curious how another firm gave all staff an AI model without building separate oversight for it. Smartsheet handled this by routing Claude through Amazon Bedrock. Ravi Soin, Smartsheet's Chief Information & Security Officer, explained that performance was only part of the decision to deploy AI company-wide: "It was whether we could govern it the way we govern everything else." By his account, the Bedrock route meant Claude inherited controls Smartsheet already had, namely auditability, data residency, and the access policy as code that its enterprise customers already rely on. Soin said, "That's what made a company-wide rollout something we could stand behind."